The five decisions of a Claude Enterprise rollout are Structure & Identity, Access, Governance, Spend and Visibility. They are planned as a connected set. Structure & Identity comes first because it defines the groups that members belong to. The other decisions then attach their settings to those groups, such as a Claude Code grant, a connector scope or a spend cap. Visibility reads across all of it. Because of these links, an administrator can use the map of decisions to predict what changes downstream when one setting changes.